An event-planning app has an agent running one script that emails caterers and another that compares venues. The planner wants to drop a single catering request. The developer worries that failing this call will bring the venue search down too.

In a Claude Managed Agents session with async tools (beta, header `managed-agents-2026-04-01`), the effect is narrower than that. When the client ends a custom tool call early with a `user.custom_tool_result` event that has `is_error` set to `true`, the script that made the call gets the error. The agent's other scripts continue, so the venue comparison carries on. One state needs different handling: if the catering call still waits for the client's confirmation, the client denies the call instead of sending a result.